Making company operations fully legible to Claude is the topic of a session at Code w/ Claude 2026. The activity to be made legible includes unstructured material such as coding sessions, Slack and calls, all gathered in a single log. The session that takes up this goal is titled "Claude & the self-driving company".